Months of careful prompt work went into the English bedtime stories that a children's audio app generates with Claude Opus 5.6. For the Portuguese version, the developer discarded all of it and sent only "write a story in Portuguese", believing that prompt craft is specific to English. The stories came back flat.

General prompting techniques from prompt engineering carry over to multilingual work with Claude and improve its multilingual output. The developer should bring the English prompt's techniques into the Portuguese one, then add three practices meant for multilingual content:

1. State the input and output languages explicitly. For fluency, ask for "idiomatic speech as if it were a native speaker."
2. Submit text in its native script rather than in transliteration.
3. Consider cultural and regional context, which often matters beyond pure translation.

The language instruction belongs in the system prompt, where it stays stable across turns.